Three review passes run over every change to a newsroom's publishing system, each using Claude Opus 4.8, and a later job merges duplicate comments and orders what remains. The prompts for the three passes still ask the model to mention only what it is sure of, so doubtful findings disappear before the merging job ever sees them.

Taking confidence filtering out of the step that finds bugs often helps with Claude Opus 4.8. When a harness has its own stage for verification, deduplication or ranking, as this one does, the finding prompt should say outright that the model is there for coverage and not for filtering:

```text
Do not filter for importance or confidence at this stage - a separate verification step will do that. Your goal here is coverage.
```

The certainty requirement comes out of all three prompts, and the later job decides what editors' engineers read.